**Q: A colleague told me the agent side of Zoom Cobrowse is basically an embedded frame pointed at a Zoom URL. Is she right?**

She is. According to the Cobrowse SDK get-started guide in the Zoom plugin of Anthropic's knowledge-work-plugins repository, agents join a Zoom Cobrowse SDK session through an iframe. Its `src` is `https://cobrowse.zoom.us/agent?pin={PIN}`, and it carries the attribute `allow="camera; microphone"`:

```html
<iframe
  src="https://cobrowse.zoom.us/agent?pin={PIN}"
  allow="camera; microphone"
></iframe>
```

The `{PIN}` placeholder stands for the session PIN, which the customer's page displays from `session.pin` after calling `startSession()`. Setting up this agent view is the last of the guide's four integration steps.